**If I only remember the topic of an old email, can Claude in Outlook find it? Is it some kind of meaning-based search?**

You can ask by topic, but the search itself runs on keywords. Claude for Outlook picks words from your request and uses them to search your mailbox. Typical prompts are "When did we last discuss the cap with Fernwood?" and "Find the email where Dana sent the revised term sheet."

Results arrive as citations, and each one opens the original message in Outlook so you can check every answer against the email itself. The search covers your own mailbox only; shared mailboxes and delegate mailboxes are not supported.